Traffic, leads, conversions, CPA (cost per acquisition) and ROAS (return on ad spend) are the five measures named in the analytics description of a marketing plugin for Claude. The autonomous AI marketing agent behind the plugin reports on these measures and tracks cross-channel performance. Its entry in the Claude marketplace is titled Helena by Enrich Labs.